**Why a mod's saved list is empty in the next session**

A notes pane in a Claude Code mod (a plugin that draws its own interface) can update its `notes` list, redraw through `$.ui.invalidate('ui.render')`, and save with `await $.store.set('notes', notes)`, yet still open empty in the next local session. Those three steps are the usual cycle for a JavaScript callback that changes drawn data, and none of them restores a value. Restoring is a separate read, which belongs in a `session.start` hook:

```javascript
let notes = []

on('session.start', async ($, e, next) => {
  notes = (await $.store.get('notes')) ?? []
  return next(e)
})
```